**Skills whose addresses start with something else**

Lukas maintains a Model Context Protocol (MCP) server that exposes repository files under addresses like `github://owner/repo/skills/refunds/SKILL.md`. Some folders hold agent instructions, and he assumes that he must copy them to `skill://` addresses before they can appear in the server's catalog.

No copy is needed under SEP-2640, the MCP Skills Extension proposal (created 2026-04-23). The `skills/list` method serves entries for a server's skills (directories with a `SKILL.md`) whatever URI scheme they use, and enumeration is uniform across schemes. Servers SHOULD use `skill://`, but MAY use a scheme native to their domain.

Lukas puts the `github://` address in the entry's `uri`, next to the usual `frontmatter` and `resources` fields. The structural rules still apply: the skill path ends in the skill's `name`, here `refunds`, and `SKILL.md` is explicit in the URI. The proposal is Final and historical, so later protocol changes are not reflected in it.